Amara's Claude Code add-on uploads test reports to her team's results server. Small reports arrive, a 6 MiB one fails, and she wonders whether the server's chain of forwarding addresses could cause trouble as well.

The add-on is a mod, a plugin with event hooks, and it sends data with the mods API method `$.http.fetch`. One call has three limits on her side of the exchange:

- The request body may be 4 MiB, counted in characters, and a call with a larger body rejects.
- The whole call may take 30 seconds, with redirects and body included.
- The call follows at most 5 redirects.

Her large report is over the body limit. Amara should shrink it or split it across several calls, and use an address that needs no more than 5 redirects.